**Q: My laptop session ended and Claude Code stopped tending my open pull request. Do I have to run `/ship` all over again to get it back?**

You don't need to. Type `/steward` at the Claude Code prompt, with your pull request's branch checked out. It skips the review and starts a new watch, which is the ongoing work in which Claude handles failing checks, merge conflicts, and reviewers' comments.

Repeat whatever you named the first time: include any base branch or bot again when you restart. For instance, if you had added a review bot called `my-lint-bot`, restart with:

```text
/steward +my-lint-bot
```